**Is there a fast sanity test for a Zoom Meeting SDK Web embed before I sink hours into debugging?**

The Zoom plugin for Claude, a partner-built plugin in the anthropics/knowledge-work-plugins repository, has three "Quick Probes" in its Meeting SDK Web preflight runbook. The first probe checks that initialization and authentication succeed before any attempt to join or start a meeting. The second checks that the join/start flow completes once on the target platform without stale state. The third checks that the core media controls, which are audio, video and share, respond to the expected events. After the probes, the runbook moves to a fast decision tree that maps symptoms to likely causes.